Damages posture is one step of the utility patent workflow in the infringement-triage skill, part of Anthropic's ip-legal plugin in the claude-for-legal repository. It covers lost profits versus reasonable royalty (with the Georgia-Pacific factors), marking, pre-suit notice and willfulness. The skill attaches a warning to the last item: reading the triage may itself factor into willfulness, and it points to the willfulness note in the plugin's freedom-to-operate (FTO) skill.